Claude Tag read-only mode divides the changes that people make in claude.ai and Slack into two groups, refused and allowed, for as long as the mode is on. Its rules span four areas: settings, channels, Slack workspaces and Enterprise Grids, and Claude Tag Bundles. A refusal binds everyone, organization owners included. The mode protects configuration managed through the Claude Tag API, a beta that only Claude Enterprise organizations can use.